**How do I pull only the Access Transparency preservation events?**

Query the Compliance API Activity Feed and set `activity_types[]` to `cmek_preserve`, the event type written when Anthropic preserves content beyond the standard retention window. With curl and a Compliance Access Key in an environment variable:

```bash
curl --fail-with-body -sS -G \
  "https://api.anthropic.com/v1/compliance/activities" \
  --data-urlencode "activity_types[]=cmek_preserve" \
  --data-urlencode "limit=50" \
  -H "x-api-key: $ANTHROPIC_COMPLIANCE_ACCESS_KEY" \
  -H "anthropic-version: 2026-10-21"
```

The same filter works for human-view events if you change the value to `anthropic_access`. The Compliance API must be turned on for you to read either type.